**Does `agents/setup.sh` in the Sentry autofix quickstart make me sign in to Sentry every time I run it?**

It doesn't. In the Sentry autofix quickstart for Claude Managed Agents, `agents/setup.sh` runs `ant apply` first, and it runs `npm run sentry-login` afterward only if the vault has no Sentry credential. The vault is the Anthropic-side store that holds the Sentry access and refresh tokens used by webhook-started sessions.

The definitions that `ant apply` keeps in sync live in `agents/issue-fixer/`, which covers three things: the agent, the environment, and the vault. If a stored credential stops refreshing later, run `npm run sentry-login` yourself. It archives the old credential and stores a new one.